Claude 3.5 Sonnet raised accuracy at Pensive, a company that builds AI teaching assistants, when it switched to that model. Anthropic's case study reported a 20% increase in grading accuracy and a 15% increase in accuracy converting PDFs to interactive worksheets; its list of results gives a range of 15-20% higher accuracy for the PDF conversion. Claude 3.7 Sonnet brought an additional 5% accuracy improvement. Pensive uses the worksheet conversion to build an accurate AI tutoring experience.